One validation function guards both ways that a board-game rules assistant launches its agent: sessions opened on demand and a job that fires on a timer. It rejects any `system.message` among the opening events, and the developer wonders whether the timed path really needs that rule.

In Claude Managed Agents the two paths differ. The `initial_events` of a deployment accept `system.message`, while the `initial_events` of a session do not. A scheduled deployment (beta header `managed-agents-2026-04-01`) is the cron-driven object that creates a session each time it fires.

The validator should be split. For direct session creation, it keeps rejecting `system.message`. For deployments, it lets that type through, but it still checks that the list holds at least one starting event, which has to be a `user.message` or a `user.define_outcome`. A `system.message` does not satisfy that requirement.